`xhigh` is the recommended starting effort level for coding and agentic use cases on Claude Opus 4.7 and Claude Opus 4.8. It is not the API default, which is `high` on both models, so it has to be requested. Whatever value a request passes in `effort`, the parameter for token spending, overrides the default. Pair `xhigh` with a large `max_tokens`; 64k tokens is a reasonable start. In the Messages API the setting appears as:

```json
"model": "claude-opus-4-8",
"output_config": {"effort": "xhigh"}
```